# Migration guide: from raw HTTP to the Anthropic Ruby SDK, keeping traces connected

A Ruby service that calls the Claude API with its own HTTP code, or through a client other than the Anthropic SDK, can take part in OpenTelemetry tracing both before and after it adopts the SDK. A span is a record of one operation, and a trace is a tree of related spans. The migration changes how the API's spans get attached to that tree.

## Before: headers carry the link

While the SDK is absent, the service writes the trace context of its active span into the outgoing request headers:

```ruby
OpenTelemetry::Trace::Propagation::TraceContext.text_map_propagator.inject(headers)
```

## After: nesting carries the link

Once the SDK makes the request, the service calls it from inside one of its own spans. Three levels result. The service's span is outermost, the SDK span is its child, and the API span is the child of the SDK span.

## Setup to add during the move

The smallest arrangement loads two libraries, adds a span processor in a configuration block, and builds a client that receives no tracing arguments:

```ruby
require "anthropic"
require "opentelemetry/sdk"

OpenTelemetry::SDK.configure do |config|
  config.add_span_processor(
    OpenTelemetry::SDK::Trace::Export::SimpleSpanProcessor.new(
      OpenTelemetry::SDK::Trace::Export::ConsoleSpanExporter.new
    )
  )
end

client = Anthropic::Client.new
```

The `configure` block is where the tracer provider gets registered. Place it so that it runs ahead of the earliest call that should be traced, because registration must come before that call. If the migrated code sends a Claude request during startup and that request should appear in traces, the block goes above it.